**I’ve granted access** is the button you click after rerunning the setup for a linked cloud account whose refresh in Claude Platform's Verification Portal said “Couldn’t verify access”. The full sequence starts on the **Linked accounts** page: click **Link account**, enter the same account, run the setup shown, click **I’ve granted access**, then **Verify**. A Google Cloud project is entered by its project ID, not the number listed on the page. If **Next** produces “Account limit reached”, tell Anthropic support that the account is already linked.